Users of a scholarship-finder app wait too long while Claude Fable 5 compiles long lists of programs, each row needing several linked lookups. The developer's plan is to split the job among helper models. Lowering effort, the setting that trades cost for intelligence on a single model, is worth testing first.

DeepWideSearch resembles this job: its 220 questions across 15 domains combine many-row collection with multi-hop retrieval. In Anthropic's measurement there, with 3 runs per configuration, Claude Fable 5 at `low` effort matched an orchestrator (a model delegating to a Claude Sonnet 5 worker) at 29% lower cost. It also took 4.5 minutes per problem, compared with 7.9 minutes at the default effort.

The developer should set Claude Fable 5 to `low`, run a sample of real searches, and check list quality, cost and elapsed time before building any delegation layer.